A runbook at a hotel booking site begins every install with "generate a new root." The engineer following it for another cluster notices that the root from an earlier install is still listed as active for the connection between claude.ai and the room inventory server.

That first line should be skipped here. An MCP tunnel in Claude Enterprise has two places for certificate authorities (CAs), and a new CA occupies one of them. With the **Your own server certificate** option, if you already created a CA for this option and it is active on the tunnel, use its `ca.crt`. Leave out both creating a CA and adding it to the tunnel. The remaining steps still apply: issue `tls.crt` and `tls.key` directly from that CA, check the server certificate, and give it to the proxy.